**Q: `analytics.projects.list` and `analytics.apps.chat.projects.list` are just aliases for the same thing, right?**

No. The Anthropic TypeScript SDK has two distinct project analytics methods in its beta organization analytics resource, and they differ in both endpoint and return type.

```ts
// GET /v1/organizations/analytics/apps/chat/projects
const chatProjects = await client.beta.organization.analytics.apps.chat.projects.list({ ...params });

// GET /v1/organizations/analytics/projects
const projects = await client.beta.organization.analytics.projects.list({ ...params });
```

The method nested under `apps.chat` returns `BetaAnalyticsProjectActivitiesPageCursor`. The shorter `analytics.projects.list` returns `BetaAnalyticsSessionProjectActivitiesPageCursor`. The type names are easy to mix up: the one containing the word `Session` belongs to the top-level projects endpoint, and the one without it belongs to the chat app endpoint.